The address `mcp.popt.in` is where the connector named Poptin Popups and Forms connects. That connector ships alongside two skills, one for performance review called `analyze-poptin-popups-and-forms` and one for management called `manage-poptin-popups`. The connector and the pair of skills together make up what is included in Poptin's Claude marketplace plugin, Pop Ups & Forms - Poptin.